**`Anthropic::Client.new(api_key: ...)`: the exception, not the default**

`Anthropic::Client.new(api_key: "your-api-key")` builds an Anthropic Ruby SDK client around a key that the caller passes in explicitly. It is reserved for cases where one specific key must be injected. In other cases the argument-free constructor is the better choice, since it resolves credentials from `ANTHROPIC_API_KEY`, `ANTHROPIC_AUTH_TOKEN` or an `ant auth login` profile and keeps keys out of the code.

```ruby
require "anthropic"

# Only when a specific key must be injected
client = Anthropic::Client.new(api_key: "your-api-key")
```